**Decision guide: which pagination scheme does a Compliance API endpoint use?**

Anthropic's Compliance API pages its list endpoints in two ways, and a client has to match the scheme to the endpoint family.

*Are you reading activities, chats, or chat messages?* Use cursor pagination. Responses return `first_id` and `last_id`, and requests accept them as `before_id` and `after_id`. Activities sort newest first, while chats and chat messages sort oldest first. The cursor parameter only chooses the page direction, and the endpoint's sort order decides what that means in time. On the Activity Feed, `after_id` therefore moves toward older entries.

*Are you listing organizations, projects, project attachments, users, roles, role permissions, groups, or group members?* Use page tokens. Each response returns `next_page`, which goes into the `page` parameter of the following request. Sort order is specific to each endpoint.

*Are you reading local or remote sessions, or their messages?* These also use `page` and `next_page`. Sessions arrive newest first, and session messages arrive oldest first by default.

*Are you fetching files?* No pagination applies, since each file is retrieved individually by its ID.

The stop condition needs its own decision. Cursor endpoints and most page-token endpoints return `has_more`, and a loop ends when it is `false`. The local and remote session endpoints omit `has_more`, so a loop over them ends when `next_page` is `null`.

Whichever scheme applies, treat the returned value as an opaque string and send it back exactly as received. The internal format of cursors and tokens is not stable, and code that parses them will break without notice.